Kwame supports a team that runs cloud coding sessions on the company's own machines. A developer needs to tell him exactly where her session is running, and he wants to know whether any runner is too outdated for a given model.

Claude Code 2.1.334 added help for both in Claude Code on the web's self-hosted environments. In a session on such an environment, the developer runs:

```
/status
```

The output includes the environment and machine names and IDs, with a copy button for each ID, so she can paste them to Kwame.

For his own question, Kwame opens the environment's admin details. A warning appears there when some runners are too old for a model. It names the model and the minimum Claude Code version.